Omar maintains the bootstrap server that configures Claude Desktop for a software reseller. The Salesforce admin has just sent him a fresh Consumer Key with the note "for getting off the beta," and he has to work out where it goes.

It goes in the managed MCP server entry, which connects Claude Desktop to Salesforce's hosted MCP server. In the `managedMcpServers` key, he replaces the `headless-360` URL and the old client ID with the current values for a production org:

```json
{
  "name": "salesforce",
  "transport": "http",
  "url": "https://api.salesforce.com/platform/mcp/v1/platform/headless",
  "oauth": {
    "clientId": "YOUR_CONSUMER_KEY",
    "authorizationServer": ["https://login.salesforce.com"],
    "callbackHost": "localhost"
  }
}
```

The name must be exactly `salesforce`, because Claude Desktop matches the entry by name to the server that the Salesforce plugin defines. Omar also updates the marketplace entry and any group permission policy copies. The beta's plugin stops working after the change, and the beta server itself retires on March 8, 2027.